A new engineering manager takes over a ten-year-old product. She suspects it is full of aging libraries and old habits, has no list of them, and notices that her developers treat security reviews as a box to tick. Anthropic's guide "Scaling agentic coding across your organization" suggests two uses of Claude Code for her situation. The first is security debt tracking, in which Claude Code identifies and catalogs technical security debt (outdated dependencies, deprecated security practices, or missing security controls) and prioritizes remediation efforts. That gives her the list and an order of work. The second is collaborative security education, in which Claude Code explains security issues in developer-friendly terms. The guide says this turns each security review into "a learning opportunity rather than just a compliance checkpoint."